# How to get started with Claude Tag as a new account manager

Claude Tag puts Claude in Slack, where you address it as `@Claude`. These steps take someone in sales or customer success from a first mention to account work.

1. **Confirm the app is installed.** Type `@Claude` in a message box and look for **Claude** with an **APP** badge. Its absence means your Slack workspace doesn't have the Claude app, and you should ask your Slack admin to install it.

2. **Confirm Claude answers in your channel.** Send a mention. Should the message go through without any response, contact your Claude organization admin, who is the person to enable Claude Tag for that channel. Pass along the setup guide when you ask.

3. **Begin with Catch up.** This use case is open to anyone and has no connection requirement. (A connection is a tool an admin linked for the channel.) Ask Claude to summarize a long thread about a customer, to summarize a whole channel, or to tell you what is waiting on you.

4. **Move on to deal and account state.** For sales and customer success, Claude can answer account questions right in the thread, write pre-call briefs and produce a weekly pipeline digest. Unlike Catch up, this work depends on a connection: the channel must have Salesforce, HubSpot or Gong linked.

Steps 1 and 2 involve different admins, so match the request to the symptom. A missing badge is a matter for the Slack admin, and an unanswered mention is a matter for the Claude organization admin.